One property manager owes a window-cleaning business for three separate jobs, and all three bills are late. The owner wonders whether that client should get three nudges or one. Under the invoice-chase skill in Anthropic's small-business plugin, the answer is one. The skill tells Claude never to draft two separate reminders to the same customer in one batch.

All of that customer's overdue invoices are to be consolidated into a single email that gives a total amount and a list of the invoice numbers. For the property manager, that means one message showing the combined sum and the three numbers. The skill gives two reasons for the rule: two emails to the same person in one batch look disorganized, and they may trigger a spam filter.